**Q: People keep saying chatbots "hallucinate." Isn't that just a fancy word for getting something wrong?**

It refers to a specific kind of wrong. A hallucination is an error in which an AI model, such as Anthropic's assistant Claude, makes something up. Anthropic considers these errors often worse than an ordinary mistake because of how they are delivered: the AI appears very confident, and it may even try to convince you that it is right. A confident tone from an AI assistant therefore does not show that the content is accurate. Anthropic does a lot of work to make Claude give accurate information, but AI models still sometimes invent things.